The hiring-screener skill in Anthropic's small-business plugin keeps employment gaps out of scoring because they can come from caregiving, illness, immigration or layoffs and are "Not evidence of anything." It excludes resume formatting and typos beyond job relevance as a proxy for schooling, counting them only if the job requires written output. Accent and ESL (English as a second language) markers in a cover letter are also excluded, as protected and unrelated unless the role is language-specific.